**Claude Enterprise seats: one named individual each**

A Claude Enterprise seat is assigned to one named individual, and only that person may use it or sign in to the account. The rule covers every Enterprise seat type, including legacy Chat, Chat + Claude Code, Standard and Premium seats. Users can't share login credentials or let others use their account. They also can't use another user's account to get around their own spend limits or usage limits.